Noor, a backend developer, updates Claude Code and meets two surprises. Her commit-and-push shortcut no longer waves through a forced push, and a health check flags a local IPv6 address in her sandbox's network list.

Both trace to Claude Code 2.1.229. That release changed `/commit-push-pr` so that git and gh commands carrying dangerous flags are no longer auto-approved. The flags named as examples were `--force`, `--amend` and `--no-verify`, and the list was not exhaustive.

It also changed how the sandbox treats IPv6 literals in network domain lists. They are bracketed, with the port outside the brackets:

```
[::1]:443
```

Ambiguous spellings are enforced fail-closed and are flagged by `/doctor`. Noor should rewrite the flagged address in the bracketed form and run `/doctor` again to check it.